`id()` on a `FileMetadata` object returns the string that identifies a file uploaded to the Claude Files API through the Claude Java SDK. Passing it to `DocumentBlockParam.builder().fileSource(...)` builds a document block that references the file from a message. The `delete`, `download` and `retrieveMetadata` methods of `client.files()` each take a file ID as their argument too. These calls carry no beta header, which requires SDK 2.56.0 or later.

```java
FileMetadata meta = client.files().upload(
    FileUploadParams.builder()
        .file(Paths.get("/path/to/doc.pdf"))
        .build());

DocumentBlockParam doc = DocumentBlockParam.builder()
    .fileSource(meta.id())
    .build();
```